A travel-booking company is retiring the old container setup for its itinerary agent. Several long jobs are still running on it and should finish, but nobody should start fresh work there. The current safeguard is a renamed setup with "do not use" in its title.

Archiving in Claude Managed Agents (beta) enforces this properly. The setup is an environment, a reusable template for session containers, and it is archived with:

```
POST /v1/environments/{id}/archive
```

The environment becomes read-only. Existing sessions continue, so the running itinerary jobs carry on, while new sessions cannot reference it.

Archiving is a terminal state, and there is no unarchive operation. Before making the call, the team should create the replacement environment and point its session-creation code at the new `environment_id`, since the old one cannot be brought back for new sessions.